**The Execution Gap in Enterprise Marketing: Gradial's Starting Point**

A marketing brief describes what a campaign should do, and a live campaign is what customers finally see. Gradial, a software startup based in North America, built an AI-native platform for the operational work that lies between the two. Its AI agents carry out content authoring, asset tagging, governance, QA and AI search optimization for enterprise teams.

Anthropic's case study of Gradial, titled "Gradial scales enterprise marketing execution with Claude Opus 4.7," counts 20-plus operational steps in that gap. They include brief building, authoring, design, QA, asset tagging, stakeholder approval chains, and coordination across fragmented tools and agencies. Together these steps can stretch a campaign's execution timeline to weeks.

Co-founder Anish Chadalavada described the situation this way: "Enterprise marketing teams don't have a creation problem. They have an execution problem. And existing software tools don't understand or integrate with the workflow context needed to solve it."

Gradial's design followed from the variety of the work. Some tasks need strong reasoning and instruction-following, some need speed, and some need memory. The team therefore made its architecture and its agent harness, the system built around the models, multi-model from launch. An orchestration engine routes each task to the model that best fits that customer's context.

One class of task proved the biggest challenge. In these tasks a model had to do three things at the same time:

1. Follow conditional instructions precisely.
2. Maintain governance across long workflows.
3. Author content within complex design systems.

"Enterprises need a true agent harness for marketing that orchestrates across complex workflows at scale," Chadalavada said.